**Code review: an Amazon Bedrock request for an end customer without EFS (Python)**

A platform that offers Enterprise Frontier Safeguards (EFS) on Amazon Bedrock submitted this change for an end customer who does not use EFS. The author copied the call from the EFS code path, which uses the Anthropic Python SDK.

```python
from anthropic import AnthropicBedrock

client = AnthropicBedrock(aws_region="us-east-1")

message = client.messages.create(
    model="us.anthropic.claude-fable-5-2",
    max_tokens=128,
    messages=[{"role": "user", "content": "Hello"}],
    user_profile_id="uprof_011CZkZCu8hGbp5mYRQgUmz9",
    extra_headers={"X-Amzn-Bedrock-ProjectIdentifier": "proj_abc123def456"},
)
```

**Remove the project header.** A Bedrock project isolates an end customer who uses EFS, and this customer doesn't need one. Delete the `extra_headers` line so that the user profile ID is the only identifier sent:

```python
message = client.messages.create(
    model="us.anthropic.claude-fable-5-2",
    max_tokens=128,
    messages=[{"role": "user", "content": "Hello"}],
    user_profile_id="uprof_011CZkZCu8hGbp5mYRQgUmz9",
)
```

**Check how the profile was made.** The user profile identifies the end customer to Anthropic. For a non-EFS customer it should be created without the attestation.

**Revisit the ticket's wording.** The ticket asks for "a workspace without EFS", which is Claude Platform language. On Amazon Bedrock that phrase translates to sending requests with no project, which is what the corrected call does.

**Confirm the account setting before merging.** This call uses a Claude Fable model. Serving Claude Fable models or Claude Opus 5.6 to end customers without EFS requires the platform's AWS account retention mode to be `aws_review` in the Region used, here `us-east-1`.